Custom skills are skills that your organization has created through the Skills API, which is out of beta and needs no beta header. To attach one to an agent in Claude Managed Agents (beta), add an entry to the agent's `skills` array:

```json
{"type": "custom", "skill_id": "skill_abc123", "version": "latest"}
```

Here `skill_id` is the ID from the Skills API and not a skill name. `version` is optional and defaults to `"latest"`.